**Getting the settings in effect for one Slack channel**

To see what actually governs Claude in a Slack channel, an admin needs values passed down from the workspace and the organization's Slack defaults as well as the channel's own. Claude Enterprise organizations request them from the beta Claude Tag API by retrieving the channel by its `slch_` ID with a flag turned on. This Python call prints the resulting instructions:

```python
import anthropic

client = anthropic.Anthropic()
channel = client.beta.organization.claude_tag.slack_channels.retrieve(
    "slch_011CZkZmRt4vNq8sHbYw2KdX", include_inherited=True
)
print(channel.settings.instructions)
```

The flag is `include_inherited`; C# and Go write it `IncludeInherited`, while Java and PHP write `includeInherited`.